**Q: Every time I open Claude Code on Bedrock there's a notice about a model and I end up on an older one. I never pinned anything. Is it broken?**

It's working as designed. At startup, Claude Code checks whether your Amazon Bedrock account can use the models it plans to run. With no pin set and the default model unavailable in your account, it displays a notice and runs that session on an earlier model version. If no Opus version is available at all, it uses a Sonnet model.

There are two ways to make the notice go away: enable the model that the notice names in your account, or pin a version of that model with the matching variable, such as `ANTHROPIC_DEFAULT_OPUS_MODEL`.